**Routing incoming Managed Agents webhooks by kind in Go**

A handler that reacts differently to different Claude Managed Agents webhook events needs a value to branch on. Branching comes after verification: the Anthropic Go SDK's beta method `client.Beta.Webhooks.Unwrap` first checks the signature and parses the raw body into an event. The kind of event is then found one level down, under `Data`, so the `switch` statement is written on `event.Data.Type`.

```go
event, err := client.Beta.Webhooks.Unwrap(rawBody, r.Header)
if err != nil {
    return
}
switch event.Data.Type {
default:
    fmt.Println("received:", event.Data.Type)
}
```